**We've settled on moving from a legacy workspace key to a personal or service account key for the Claude API. What order should we do things in? I was going to delete the old one first.**

Leave the old key for last. The replacement has four steps:

1. **Decide the key type:** personal for a tool only you run, service account for a shared or unattended workload.
2. **Create the new key,** scoped to the old key's workspace unless the integration needs several.
3. **Deploy the new key** wherever the integration reads the old one, usually `ANTHROPIC_API_KEY` or a secrets manager entry.
4. **Retire the old key:** disable it in the Claude Console, confirm that requests still succeed, then delete it.

Deletion is permanent, while disabling can be undone.